**The "HIPAA configured" label in Claude Desktop**

**HIPAA configured** is a label that Claude Desktop shows in the account menu once the organization's HIPAA configuration has been applied and the app has been quit and opened again. Members who don't have unified Claude see the label in the title bar as well. On a Mac, the title bar's label is visible only with the sidebar open. Administrators look for the label when confirming the setup for Cowork (local mode), which means Cowork running locally in Claude Desktop. It looks the same under the unified and the earlier configuration.